**Q: Our hooks are Bash scripts and nobody wants to rewrite them. What's the minimum needed so they work in Claude Desktop on 3P on Windows PCs that lack Git?**

Three steps keep a Bash hook working, whether it's in a plugin or in Claude Code managed settings:

1. Install Git for Windows in its default location, `C:\Program Files\Git`, on each device.
2. Remove `"shell": "powershell"` from the hook if it's set.
3. Quit and reopen Claude Desktop.

Decide too what should happen when the hook breaks. A hook that fails or times out lets the tool call go ahead. To stop the tool call in that case, add this to the hook:

```json
"onFailure": "block"
```